The Clio plugin's listing in the Claude marketplace makes two statements about data. The first is that a user's matters and firm data stay securely governed in Clio. The second is that Claude reaches only what the user's Clio permissions allow. The plugin connects Claude to Vincent, Clio's legal AI agent.